**Bringing existing External Storage under Terraform**

If your organization already has Anthropic External Storage, a bucket in its own cloud account that receives inference data from attached workspaces, you can manage it with the Anthropic Terraform provider by supplying its ID. Imported storage is not activated by Terraform. The command to use is `terraform import`, and the target is an `anthropic_beta_external_storage` resource, with the ID in place of `<external_storage_id>`:

```shell
terraform import anthropic_beta_external_storage.example_beta_external_storage '<external_storage_id>'
```